**`evaluate_retrieval` (Python, Claude Cookbook contextual retrieval guide)**

`evaluate_retrieval` is the scoring function in the Claude Cookbook guide on contextual retrieval, published September 13, 2024. Each test query has one or more golden chunks, the chunks that retrieval should return. For a query, the function counts how many golden chunks appear in the top k results and divides that count by the number of golden chunks. It then averages the per-query scores over all queries and multiplies by 100 to produce the Pass@k rate, returned as `pass_at_n`.

```python
query_score = chunks_found / len(golden_contents)
total_score += query_score
# after the loop over queries
average_score = total_score / total_queries
pass_at_n = average_score * 100
```